**Decision guide: where to start a clinical trial protocol with Claude**

Claude's sample Clinical Trial Protocol skill supports two starting points. The right one depends on how far your team's planning has come.

**You have not chosen a study design.** Ask Claude to use the skill in Research Only mode. In that mode Claude can summarize its research and suggest a study design, without writing a protocol draft. The choice is not final, because you can continue to a full protocol afterward.

**You have a planned primary endpoint.** The primary endpoint is the main outcome that the trial will measure. Ask for the full draft, and put a checkpoint in front of it. Tell Claude to test the endpoint against similar trials and FDA guidance first, to list risks and alternatives, and to cite its sources. Also tell it to wait until you confirm the endpoint and the sample size assumptions. Once you confirm them, Claude can write the protocol in your company's template.

**Which connectors to add.** Connectors let Claude search outside services, and two of them apply here.

| Connector | Status | What Claude can do with it |
|---|---|---|
| Clinical Trials | Required | Search ClinicalTrials.gov and read each trial's full eligibility criteria |
| PubMed | Optional | Search published studies |

Add PubMed when you want Claude to look through the published literature as well as ClinicalTrials.gov. The skill itself needs code execution and web search. Any protocol that Claude drafts is not medical, legal or regulatory advice and should go to your experts for review.